**Finding the sweet-spot tenor for a carry trade**

Identifying the sweet-spot tenor for an FX carry trade starts from a view of carry across maturities. In the LSEG Financial Analytics Plugin, that view spans tenors from ON (overnight) to 1Y and lists three measures for the currency pair: forward points, annualized carry and cumulative carry. Claude builds it by calling `fx_forward_curve` for the pair, running list before calculate. This is the "Map the Full Carry Curve" step of the `/analyze-fx-carry` command.